**If our Claude Fable 5.2 rollout goes badly, can we roll live conversations back to the old model with the reasoning intact?**

No. Compatibility of thinking blocks, the parts of a response that hold the model's reasoning, runs one way. Claude Fable 5.2 reads blocks from earlier models on the Claude API and, where offered, on Google Cloud Vertex AI. No model released earlier reads the blocks Claude Fable 5.2 produces, and Claude Fable 5.1 is no exception. Moving a conversation forward to `claude-fable-5-2` on those platforms keeps earlier thinking readable, but rolling it back leaves the newer blocks unreadable to the older model.

An account limit applies as well. Claude Fable 5.2's thinking blocks work only in the account that produced them or in an account linked to it.